**Q: Our Claude API bill is too high. Shouldn't the first move be swapping to a cheaper model?**

No, save that for last. The model you choose sets the intelligence ceiling, so it comes after every lever that leaves the ceiling alone, such as prompt caching, trimming input and output tokens, and batch processing. Without an eval (a test set that scores your workload), a model swap is the riskiest change you can make.

There is one exception. If the project has an eval and you are changing one thing at a time against it, you can explore model and effort together early. The eval can reveal that a stronger model at lower effort is the cheaper combination, a case that stays invisible otherwise.